**Q: Am I correct that CiteLLM says it doesn't train on the PDFs I upload? And how do I log in?**

You are correct. CiteLLM, a connector in the Claude marketplace that attaches page and passage citations to Claude's answers about PDFs, states that your PDFs are never used for training. It also states that they are private and temporary by default. These are CiteLLM's own statements in its marketplace listing, and "by default" is the wording it uses for the private and temporary handling. As for logging in, you sign in to CiteLLM with Google.